"Zoom Phone Smart Embed CRM Integration", a guide in the `zoom-general` use-case index, integrates Smart Embed events, Phone APIs, and CRM workflows with migration-safe data handling. The same index, in the partner-built Zoom plugin of anthropics/knowledge-work-plugins, lists "Rivet Event-Driven API Orchestrator", which builds a Node.js backend combining webhook handling and API orchestration with Rivet, and "Probe SDK Preflight Readiness Gate", which runs browser/device/network diagnostics before launching meeting or video session workflows.